An unmatched user profile ID is one that corresponds to none of the user profiles you created for your end customers. On Amazon Bedrock and on Claude Models on Google Cloud (Google managed), a Claude request that carries such an ID may still succeed. The response therefore can't serve as evidence that the ID belongs to you. Both platforms do reject malformed IDs with a `400` (Bedrock on the requests that can carry an ID), but passing that check is different from matching one of your user profiles.